**If I send a `system.message` in Claude Managed Agents, it only affects that one turn, so I have to resend it each time. Correct?**

No resending is needed. A `system.message` event appends privileged system-level context to the session, and that context applies to the turn it accompanies and to all subsequent turns. Say you use it on turn five to tell the agent that reports should use metric units: that context also applies on turn six and beyond.

The condition to check is model support. Only some models accept the event in the Managed Agents beta (header `managed-agents-2026-04-01`). When the session's primary model is unsupported, the API rejects the event with `model_does_not_support_mid_conversation_system`, so have your code handle that rejection.